**How to shortlist a model when cost per attempt has a ceiling**

Suppose finance gives your Claude Platform coding agent a maximum spend per attempt. You can build a first shortlist from Anthropic's internal agentic-coding benchmark, which grades 370 repository tasks with the repositories' own tests. Every row is one model with no advisor, at the effort level shown.

| USD per attempt | Model and effort | Score | Attempts per task |
| --- | --- | --- | --- |
| $0.16 | Claude Sonnet 5.5, `medium` | 62.7% | 1 |
| $0.33 | Claude Sonnet 5.5, `high` (default) | 77.8% | 1 |
| $0.35 | Claude Opus 5.5, `low` | 74.8% | 1 |
| $0.84 | Claude Opus 5.5, `medium` (default) | 86.6% | 5 |
| $1.05 | Claude Fable 5.2, `low` | 88.9% | 1 |
| $1.38 | Claude Opus 5.5, `high` | 88.4% | 5 |
| $4.11 | Claude Opus 5.5, `xhigh` | 91.1% | 1 |

1. **Strike the rows above your ceiling.** At $0.40, three remain.
2. **Check what the cheapest row gives up.** Claude Sonnet 5.5 at `medium` cost about 48% of its `high` price and scored about 15 points lower in the September 24, 2026 runs.
3. **Look one row past the ceiling.** At their defaults, Claude Sonnet 5.5 trailed Claude Opus 5.5 by about 9 points for about two fifths of the cost. The 128,000-token output cap cut off no Sonnet 5.5 attempt, so truncation does not explain that gap.
4. **Cross model lines.** With $1.50 available, test Claude Fable 5.2 at `low` against Claude Opus 5.5 at `high`; they scored half a point apart, with different attempt counts.
5. **Expect smaller gains higher up.** Claude Opus 5.5 added 11.8 points from `low` to `medium`, then 1.8 and 2.7.
6. **Run the finalists on your own tasks.**